One hour is the lifetime of the example token for the Zoom Cobrowse SDK. The figure comes from adding 3600 seconds to the issue time: `iat` holds the current time in whole seconds, computed as `Math.floor(Date.now() / 1000)`, and the expiry is derived from it.

```javascript
const exp = iat + 3600; // 1 hour
```

This calculation sits at the start of `generateCobrowseToken(userId, userName, roleType)`, the token server function shown in the Zoom plugin's get-started guide.